Cowork sessions can send less content to an OpenTelemetry collector after a Team or Enterprise admin saves a **Content capture** selection, if that selection omits categories listed in devices' `otlpContentCapture` keys. Ticking the checkbox for every listed category avoids the drop, with one exception. A single key category can't be ticked because no checkbox exists for it, and a saved selection therefore always excludes it: `toolContent`.